**We tagged a Claude project three weeks after the team started using it. Will the earlier spend roll up under the tag once reports refresh?**

It won't. Project tags on Claude Enterprise, which label a project with a code such as `CC-1042` under a category such as `cost_code`, aren't retroactive. Spend counts toward a tag only from the moment the tag is added, so those first three weeks stay outside it. Changing a tag later works the same way: past usage remains under whatever tag the project had at the time. For complete totals, add tags before work starts. Reporting also begins only when project tags became available to your organization, so don't read earlier dates as the full history.